John Albert's tips for business development teams starting with Claude include giving Claude examples of how the team works. The Anthropic business development rep explains the reason in one line of his August 7, 2026 article: "Claude drafts against the context you give it." For outbound work, where reps build pipeline by reaching out to accounts, he says those examples can include messages that worked and the team's ideal customer profile.